**Can a fallback credit token be looked up, revoked or counted?**

A developer using the Claude API's fallback credit beta can't call an endpoint to inspect or cancel the token that came with a refusal, because no such endpoint exists. Unless the token came from a message thread, the API keeps no record of it. A developer who sends the retry body to token counting has to strip one thing first, since token counting rejects it: the `fallback_credit_token` field.